A tidy-minded programmer sorted the header lines at the top of a file alphabetically, and now her Windows meeting app no longer builds. According to the Zoom plugin's Windows Meeting SDK skill, in Anthropic's knowledge-work-plugins repository, include order is critical with the Zoom Meeting SDK for Windows, and the wrong order causes build errors. `<windows.h>` must come first. `<cstdint>` must come second, because the SDK headers use `uint32_t`. Other standard headers follow, and `<zoom_sdk.h>` comes after them:

```cpp
#include <windows.h>      // MUST be first
#include <cstdint>         // MUST be second (SDK headers use uint32_t)
// ... other standard headers ...
#include <zoom_sdk.h>
```

She restores that order. For other dependency fixes the skill points to its Build Errors Guide, `troubleshooting/build-errors.md`.